A usually temporary failure to check a git worktree doesn't cost a Claude Code session its link to that isolated checkout. On an interactive resume, the binding stays in place, although the session runs in the current directory with no isolation for now, so the first step is another resume. For repeated failures, start a new session and enter the worktree to get a specific refusal; the fault it names may lie in the main checkout's metadata instead of the worktree's. This case is reported by the message starting `Could not verify your worktree <path> this time`.